To find the key and secret needed for collaborative browsing on a website, a developer starts in Zoom Workplace. From the **Advanced** menu, the path leads to **Zoom CPaaS** and then **Manage**. Clicking **Build App** comes next, after which the developer looks for the values labeled **SDK Key** and **SDK Secret**. These are the credentials for the Zoom Cobrowse SDK, and the route to them is described in the Zoom plugin's get-started guide in Anthropic's knowledge-work-plugins repository.